**List Message Batches (Claude API)**

List Message Batches is the Claude API endpoint that lists all Message Batches within a Workspace. It uses the `GET` method on `/v1/messages/batches`, with no batch identifier in the path. The ordering runs from newest to oldest: the most recently created batches are returned first. Each Message Batch in the list is a batch of Message creation requests.

```
GET /v1/messages/batches
```